# How to Deliver a Trade Study Report

These steps reflect what the `trade-study-report` skill in the Claude for Manufacturing plugin tells Claude to do once a comparison of design options is finished.

1. **Assemble all four outputs.** These are the scored comparison table; the sensitivity analysis, with its flip points, most decision-sensitive criterion and winners regime by regime; the decision memo; and the constraint compliance summary, which lists disqualified options separately along with the requirement each one violated.

2. **Leave the memo's style alone.** The memo is a controlled document. It follows the plant's own trade study template and is never restyled. If no template is on file, use a plain neutral format and say that the template is missing. The house artifact style applies only to a separate internal comparison view that the team refers back to in review.

3. **Print every document in the reply, in full.** The person reads the reply, and a document that sits only on disk has not been seen or checked.

4. **Save a copy if useful.** Word or Excel is fine as an addition, and `.txt` is never used. A file cannot replace the reply.

5. **Summarise handoffs.** A record passed to another skill is saved and summarised, never pasted as raw YAML.

6. **Put memory in the right place.** Memory blocks are written where the plant's memory lives.

7. **Ask who is approving.** The name on an approval is requested from the person and never taken from the account.